Whatever directory you give to `--workdir` serves two purposes for the `ant` CLI worker in self-hosted Claude Managed Agents (beta). The worker downloads skills there, and tools read and write their files there. Make the directory before launching the worker, because it has to exist at startup. Omitting the flag uses the current directory.

```bash
mkdir ~/agent-files
ant beta:worker poll --workdir ~/agent-files
```